**Does zero data retention cover Claude Managed Agents?**

*I had it in my head that zero data retention applies to everything on Claude Platform. Does that include Managed Agents?*

It doesn't, apart from one exception. Claude Managed Agents (beta, header `managed-agents-2026-04-01`) is not eligible for zero data retention, usually shortened to ZDR. The exception is self-hosted Managed Agents under Legacy ZDR. Both parts of that condition matter: the Managed Agents use has to be self-hosted, and it has to fall under Legacy ZDR.

Keep in mind how sessions behave, too. A session, where an agent runs tasks, is a stateful resource, and its transcript persists until you delete it. These terms cover `/v1/agents`, `/v1/sessions` and `/v1/environments`.